To juggle a work account and a personal account on gitlab.com, Chloé gave the host a nickname in her SSH setup, and her clone's remote address uses it. When she asked for a merge request, she received a code review and no commit.

The nickname is an SSH host alias, and it affects `/ship`, the Claude Code command that opens a merge request or pull request. A gitlab.com, bitbucket.org, or Azure DevOps remote whose address uses an SSH host alias can make `/ship` go to the review and commit nothing. No `/ship didn't commit or push` message appears in this case.

The fix has two steps in a set order. Chloé first switches the remote to its `https` address, which on GitLab ends in `.git`; `git remote set-url <remote>` followed by the address makes that change. Then she pushes the branch herself.